**Sequence for a direct EFS applicant**

**Q:** Quick checklist, please: what order do things happen in when a customer applies to Anthropic for Enterprise Frontier Safeguards (EFS)?

**A:** On Claude Platform, each such customer goes through five steps:

1. Create their user profile, if they have none, with `access_type` set to `application`.
2. Send the "Apply from a vendor's link" instructions, and create an enrollment link when they're ready, unless they already linked the profile for internal use.
3. Poll the profile's `storage`, `cmek` and `human_review_exemption` feature statuses until all are `active`.
4. Set up the customer's bucket and key.
5. Add the user profile ID to every request in the `anthropic-user-profile-id` header.

Until the last step, serve them as a customer without EFS.